**Q: Someone told me Claude can only read code files in Python and JavaScript. True?**

That's mistaken. Anthropic's Claude product overview page says that Claude can understand code files in "pretty much any programming language". Python (.py) and JavaScript (.js) open its list of examples, which goes on to TypeScript (.ts), React (.jsx, .tsx), Java, C/C++, Go, Rust, Ruby, PHP, SQL and shell scripts. The list closes with "etc.", so those languages are illustrations and not a fixed limit. Anthropic's phrase is "pretty much any", which is broad but stops short of promising every language.